The forward slash is how prompts are reached in the CLI of the example MCP (Model Context Protocol) client built in the Claude Academy course on Claude with Google Cloud's Vertex AI. Typing it makes the MCP server's available prompts appear as commands. After a prompt such as "format" is selected, the CLI asks the user to choose values for any required arguments, which for "format" means picking the document to format.